**When a declined request still gets an answer**

A safety classifier can decline a request from an agent, yet a reply can still arrive, written by another Claude model that Anthropic selects. That substitute may be less capable than the agent's configured model. On a self-hosted Claude Managed Agents server whose `inference.provider` is `anthropic`, this behavior is on by default for every agent that does not pin an inference region. The mechanism is called server-side fallback.